# How to set a plugin marketplace's default installation setting with curl

These steps use the Update Plugin Marketplace endpoint of the Claude Plugins API. They apply to Claude Enterprise organizations without HIPAA readiness enabled, since the API is not offered to organizations with it enabled or to Claude Platform (Claude Console) organizations.

**1. Get the credential.** The call needs an Admin API key that carries the `write:plugins` scope. Store it in the `ANTHROPIC_API_KEY` environment variable.

**2. Identify the marketplace.** The `marketplace_id` path parameter is a string starting with `marketplace_`, such as `marketplace_01HxQ3v9KpZ2mTn8RwLc4Ys7`. Put the ID of one of your organization's own marketplaces in `MARKETPLACE_ID`.

**3. Send the request.** This one sets the default to `available`:

```bash
curl https://api.anthropic.com/v1/organizations/plugin_marketplaces/$MARKETPLACE_ID \
    -H 'Content-Type: application/json' \
    -H 'anthropic-version: 2026-10-21' \
    -H "Authorization: Bearer $ANTHROPIC_API_KEY" \
    -d '{
          "default_installation_preference": "available"
        }'
```

**4. Read the response.** A successful call returns status 200 with a `PluginMarketplace` object. The sample below shows the shape, for a marketplace whose default is `auto_install`:

```json
{
  "id": "marketplace_01HxQ3v9KpZ2mTn8RwLc4Ys7",
  "created_at": "2026-03-14T09:26:53.589793Z",
  "default_installation_preference": "auto_install",
  "last_sync_ended_at": "2026-03-14T09:26:53.589793Z",
  "last_sync_read_sha": "9fceb02d0ae598e95dc970b74767f19372d61af8",
  "name": "engineering-tools",
  "owner": {
    "type": "organization"
  },
  "source": "directory",
  "sync_status": "success",
  "type": "plugin_marketplace"
}
```

The `id` and `name` fields identify the marketplace, and `default_installation_preference` holds its default. In this sample the `owner` has type `organization`, the `source` is `directory`, and `sync_status` reads `success`. Decide on the change before running step 3, because a default that has been set can later be changed to a different value but never removed.